**Delegation in a Claude Managed Agents multiagent session (beta)**

Delegation is the coordinator agent's handing of a piece of work to a subagent. In a Claude Managed Agents multiagent session, each delegated piece runs in its own thread, a context-isolated event stream that starts with a fresh context window. Threads run in parallel in the same container. Only the subagent's report comes back to the coordinator, so the material the subagent read along the way stays out of the coordinator's context, which remains small.